**Two situations where Claude answers without thinking first**

Responses from an effort-capable model, such as Claude Sonnet 5.5 with adaptive thinking, can lack thinking blocks for two distinct reasons. In the first, the problem was simple and the level was low, so Claude skipped reasoning entirely. In the second, the request was a follow-up in a tool-use loop that did nothing but process tool results, and such requests can go without thinking whatever the level. The setting behind the first case is the Claude API's `effort` parameter, whose higher levels lead Claude to think more readily and at greater length.